Game masters use a tabletop campaign helper that draws dungeon maps in the background. At the end of a session, the app asks the Claude Messages API to condense the chat, and gets a 400 error even though the last map finished an hour ago.

The map tool is async: its call was first answered with a running result (`status: "running"`), and the finished map came as a late result, a second `tool_result` for the same call. While `messages` contains a running result or a late result, a request that sets the `compaction` parameter, known as compaction on demand, returns a 400 error. Waiting for all calls to end changes nothing.

The helper can use compaction at a token threshold instead, through the `compact_20260112` edit. That edit is a separate mechanism from the `compaction` parameter and is supported with async tools.